# Pull request description: upgrade the desktop automation agent to Claude Mythos 5.2

**Summary.** This change moves our Python Messages API agent from Claude Mythos 5.1 to Claude Mythos 5.2, a model available only to organizations verified through Anthropic's verification programs. The agent runs on the Claude API.

```python
model = "claude-mythos-5-1"  # Before
model = "claude-mythos-5-2"  # After
```

**Computer use.** The `computer_20251124` tool is gone from `tools`, `computer_toolset_20260801` is declared in its place, and the agent loop is updated for the toolset. Claude Mythos 5.2 answers the older tool with a 400 error everywhere except Amazon Bedrock, so the Claude API deployment could not keep it.

**Advisor.** The agent uses the advisor tool (beta), where the model doing the task is the executor and a second model is its advisor. With Claude Mythos 5.2 as executor, the advisor's `model` has to be `claude-mythos-5-2` or `claude-fable-5-2`. This PR picks `claude-mythos-5-2`.

**History.** We assemble `messages` ourselves, and one helper rewrote old tool results. It now only appends. The earlier-turn edit test was run against `claude-mythos-5-2` until no `prefix_binding_mismatch` entry remained. Appending also keeps the prompt cache warm.

**Refusals.** The response handler now recognizes `stop_reason: "refusal"` and inspects `stop_details.category` before touching content.

**Still to do before merge:**

- [ ] Repeat the effort sweep, meaning our evals at each effort level.
- [ ] Record new cost and latency baselines.
- [ ] Reread the system prompt, skills and other instructions that were written for earlier models.